7,500 seconds covers the default 60- to 90-minute life of the Microsoft Entra `client_credentials` token that an Azure Kubernetes Service (AKS) pod presents to the Claude API. Continuous Access Evaluation (CAE) or a token-lifetime policy in the tenant can stretch it beyond that figure, and the Workload Identity Federation exchange then fails. The remedy is on the federation issuer, editable on the **Issuers** tab of the Claude Console's Workload identity page, though accepting longer lifetimes extends how long a leaked token can be exchanged. The field to increase is `max_jwt_lifetime_seconds`.